**Is every form of Claude's thinking HIPAA eligible?**

*So thinking, adaptive thinking, and that titles display option: I'd guess they're one feature with one eligibility answer?*

Nearly. In the Claude Messages API, thinking (`thinking`) and adaptive thinking are eligible for HIPAA readiness and for zero data retention (Legacy ZDR and the beta Enterprise Frontier Safeguards ZDR). Thinking titles, requested with `display: "titles"`, are ZDR eligible but not HIPAA eligible.

The API enforces this exception. When a HIPAA-enabled organization sends the `thinking-display-titles-2026-12-01` beta header, the request returns a 400 error, so such organizations should omit the header.

For Legacy ZDR, eligibility applies to a Covered Model (one that otherwise requires 30-day retention) only if your organization qualifies to use it under that arrangement.